# Questions about Claude plugin limits and controls

**Is a plugin built separately for each Claude product?**
No. One plugin folder installs in chat (claude.ai on the web, the desktop app, and the mobile apps), in Cowork (tasks in the desktop app), and in Claude Code (the terminal, IDE extensions, and the desktop app's Code tab). The three load different subsets of its components.

**What happens to a component that a surface doesn't support?**
A component that the surface ignores is skipped, which is why a plugin can appear complete in one place and partial elsewhere. A component that can't be installed makes the surface refuse the whole plugin.

**How large can a plugin be?**
In chat and Cowork, the ceiling is 5,000 files and 200 MB per plugin. **Upload plugin** takes files up to 200 MB as well.

**How many marketplaces can one person add?**
A marketplace is a source of plugins. For chat and Cowork you can add as many as 25 yourself, counted for your account in each organization. Claude Code applies no account limits, because its installs are per machine.

**Who decides which plugins members get in chat and Cowork?**
An organization Owner does, by setting each plugin to **Not available**, **Available to install**, **Installed by default**, or **Required**.

**What is the equivalent for Claude Code?**
Managed settings. There an admin can force-install plugins and can allowlist or block marketplaces.